**Q: I'm building my first MCP client. With the metadata-URL approach, do I have to contact each server operator or keep a list of servers ahead of time?**

You don't. Under SEP-991, the Model Context Protocol (MCP) proposal created 2025-07-07, a client using Client ID Metadata Documents needs no pre-coordination and no advance knowledge of servers. Your job is to host the metadata document, a JSON file at an HTTPS URL that also serves as your client ID. Trust flows from your client's domain instead of from prior registration. Hosting the document does not guarantee access everywhere, though, because a protected server can restrict access to trusted domains or specific clients. SEP-991 records the design as accepted, and the current MCP specification carries the authoritative requirements.